# Troubleshooting Claude Code Bash sandboxing

Bash sandboxing restricts the folders that Claude's shell commands can write to and the hosts (websites or servers) they can connect to. These are symptoms you may meet with it.

**A program fails when Claude runs it sandboxed.** It may need a folder or host outside those the sandbox allows by default. Tools that keep a cache or build output somewhere other than the folder you launched Claude Code from can break on their first write there.

**Writes to a folder in `sandbox.filesystem.allowWrite` fail with `Read-only file system`.** On Linux and WSL2 this happens when the folder didn't exist before you added it to the setting. Create each folder first, then list it.

**The sandbox test commands return errors.** That is the intended result for these two, run in the Manual permission mode:

```bash
touch ~/sandbox-probe
curl --noproxy '*' https://example.com
```

The `touch` command should report `Operation not permitted` on macOS, or `Read-only file system` on Linux and WSL2. The `curl` command should report `Could not resolve host`. Claude is the one who receives this text, so ask it to tell you what each error says.

**The file `~/sandbox-probe` exists after the test.** Remove it. Next, type `/sandbox` to verify that sandboxing is on and that its required programs are installed.

**The Mode tab of `/sandbox` has no "No sandbox" option.** The **No sandbox** option can disappear when your administrator has turned on `allowManagedDomainsOnly` and you have enabled sandboxing in your user settings. Deleting the `sandbox.enabled` key from `~/.claude/settings.json` restores it. Other projects that rely on that file lose sandboxing as a result.